**Does one pagination helper work across the whole Claude API?**

*I wrote a nice helper for Managed Agents lists that reads `next_page` and sends `page`. I pointed it at Message Batches and couldn't find `next_page`. Aren't all lists the same?*

They aren't: the Claude API has two cursor schemes. Most Claude Managed Agents (beta) list endpoints take `page` and return `next_page`. Message Batches, Models and several Admin API endpoints use a different scheme. Their requests take `after_id` or `before_id`, and their responses return `has_more`, `first_id` and `last_id` instead. Your helper needs a second code path for those endpoints. Check each endpoint's reference page for its exact pagination fields before deciding which path applies.